**What Proceeds and What Waits in close-month**

The close-month skill, part of Anthropic's small-business plugin, chains month-end-prep, cash-flow-snapshot and report-builder. Its actions differ in whether they need the owner's approval.

| Action | Needs the owner? | What the skill tells Claude |
|---|---|---|
| Moving past the close | Yes | Month-end-prep's Step 6 sign-off holds; every flagged item is triaged or explicitly skipped first |
| Fixing a flagged item | Yes | Show the gap, recommend the action, wait |
| Deleting a suspected duplicate | Yes | Show both records side by side and get explicit confirmation |
| The forecast step itself | No | It has no gate because the forecast is read-only |
| Saving the packet to the owner's own drive | No | Saving is automatic |
| Sending the packet to an accountant or anyone else | Yes | Draft the message, show it, wait |

The owner signs off on the work of month-end-prep, which turns the target month into a reconciliation table, a profit-and-loss (P&L) narrative, an XLSX packet with a one-page PDF, and flags for uncategorized transactions, suspicious duplicates and missing receipts.

The ungated forecast step starts only after that sign-off. There, cash-flow-snapshot draws on the reconciled month and produces a 30/60/90-day forecast with confidence bands and named risks.

Report-builder then merges the P&L narrative, the packet and the forecast, giving the chat summary before the workbook. The report definition is saved so that next month's close reuses the same pack.